**SCIM directory sync → Sync (Claude Enterprise)**

The Sync action under SCIM directory sync is how a Claude Enterprise admin re-syncs a group after renaming it in the organization's identity provider (IdP). Its full path is Organization settings → Organization and access → User provisioning → SCIM directory sync → Sync. The step applies to organizations that use SCIM provisioning, where the IdP is the source of truth for user accounts, and it is required after a rename. Members of a group whose IdP name no longer matches the name configured in Claude.ai lose access to the organization until the group mappings are updated.